**Q: On our Claude Code self-hosted runner, `EnterWorktree` started refusing to enter a submodule, and also a second repo. We have workspace trust on. How do we get around it?**

This is a breaking change from Claude Code 2.1.352 (December 17, 2026). On the self-hosted runner with workspace trust, `EnterWorktree` was changed to refuse two things: a submodule, and a repository that the session didn't start with.

There are two alternatives. One is to use `cd` instead of `EnterWorktree`. The other is to add this flag in your wrapper, with the folder's path in place of `<path>`:

```
--add-dir <path>
```

The refusal was stated for the self-hosted runner under workspace trust, which matches your configuration.